**Our engineering manager wants to know what people actually get done with Claude Code, and whether they keep its suggested edits. Can we measure that?**

Both are measurable with the Claude Code Analytics API, an Admin API endpoint on the Claude API at `/v1/organizations/usage_report/claude_code`. On the productivity side it tracks sessions, lines of code added, lines of code removed, and the commits and pull requests created using Claude Code.

For the second question, look at the tool usage metrics. They show acceptance and rejection rates, broken down by tool, for four Claude Code tools: Edit, MultiEdit, Write and NotebookEdit. All of these figures are aggregated by day and attributed to an actor, meaning the user or API key that performed the actions.